**Q: My Claude Enterprise admin mentioned MCP tunnels. I build on the Claude API, so do I already have them through Claude Platform?**

Not automatically. On Claude Platform, MCP tunnels are a research preview feature, and you have to ask for access before you can try them. The request form is at https://claude.com/form/mcp-tunnels.

Your admin may also be talking about something else. Claude Enterprise has its own MCP tunnels offering, covered separately under the name "MCP tunnels in Claude Enterprise." If your goal is to deploy the tunnel stack for Claude Platform, for example with Docker Compose on a VM, submit the request form first and follow the Claude Platform instructions. If you are working in Claude Enterprise, use the Enterprise material instead.